**Q: My understanding is that every skill tested with skill-creator needs pass/fail checks, even one about writing style. Is that right?**

No. Anthropic's skill-creator skill, from the claude-plugins-official repository, says that subjective skills such as those for writing style or design quality are better evaluated qualitatively. Its instruction is: "don't force assertions onto things that need human judgment." Assertions are the quantitative checks graded against a test run's outputs, and skill-creator describes good ones as having two properties. They are objectively verifiable, and they have descriptive names. The names matter because assertions appear in the benchmark viewer, where someone glancing at the results should immediately understand what each one checks.